Claude artifacts (work such as docs and decks that Claude keeps open beside the chat) sometimes come out as a different kind than the user intended. The fix is to say which one was wanted, for example "make this a Claude Slides deck" or "give me this as a file for PowerPoint." Claude Whiteboards, in beta on paid plans (Pro, Max, Ultra, Team, Enterprise), are requested in the conversation in the same manner: "Start a whiteboard to plan our product launch."